`H:` and `A:` are the speaker labels inside the `EXAMPLES` string of Anthropic's Python support chatbot for the Claude API. `H:` marks what the customer says and `A:` marks the assistant's reply. Every pair sits in its own numbered tag, running from `<example 1>...</example 1>` to `<example 5>...</example 5>`. A single introductory line, "Here are a few examples of how you can interact with customers:", precedes the tags. This excerpt keeps that line and the second exchange only.

```python
EXAMPLES = """
Here are a few examples of how you can interact with customers:

<example 2>
H: Hi, what are your business hours?

A: Our business hours are Monday to Friday, 9 AM to 5 PM EST.
If you have any questions or need assistance, feel free to reach out during those times.
How else can I assist you today?
</example 2>
"""
```